**Q: I'm on Windows. Will the result-saving code in the Claude orchestration mode example hold up with ten subagent threads writing?**

Yes. The Python example for the Claude API persists subagent results through a helper called `journaled`, and its write path is built for many fan-out threads:

```python
_journal_lock = threading.Lock()

# inside journaled(), after the result is computed
with _journal_lock:
    journal = _load_journal()
    journal[key] = result
    temp = f"{JOURNAL_PATH}.tmp"
    with open(temp, "w") as file:
        json.dump(journal, file)
    os.replace(temp, JOURNAL_PATH)
```

The lock admits one writer at a time. Re-reading the journal while holding it picks up entries that other threads saved in the meantime. The updated JSON goes to a temporary file first, and `os.replace` then swaps it over `JOURNAL_PATH`, the journal's location. That swap is atomic on Windows as well as on POSIX systems.